Bringing an internal tool to Claude can be done without opening inbound firewall rules, publishing a public endpoint or setting up IP allowlisting on the origin. Claude reaches the Model Context Protocol (MCP) server inside the team's private network, and that server stays off the public internet. The feature that does this, in research preview as of July 28, 2026, is MCP tunnels.